**I read that environment variable credentials aren't supported with self-hosted sandboxes. Does that rule them out on our own Claude Managed Agents server?**

That statement describes the hosted service, not a self-hosted Claude Managed Agents server. Your server accepts environment variable credentials on one condition: the egress gateway must be on. The gateway is a proxy between your sandboxes and the internet, and it starts out off.

With such a credential, the agent's commands can call a service even though the sandbox never holds the secret. The sandbox has only a placeholder. When a request goes to one of the hosts that the credential lists, the gateway puts the real value into it.